**I'm new to the Zoom Video SDK for Web and want a blur toggle plus a custom picture behind the user. Are those separate methods?**

No, one method on the media stream handles all three states. `stream.updateVirtualBackgroundImage()` blurs the background when given `'blur'`, shows a custom image when given an image URL, and removes the virtual background when given `undefined`. The partner-built Zoom plugin's video-sdk/web skill, in Anthropic's knowledge-work-plugins repository, says to always check support first with `stream.isSupportVirtualBackground()`:

```javascript
const stream = client.getMediaStream();

if (stream.isSupportVirtualBackground()) {
  // Blur background
  await stream.updateVirtualBackgroundImage('blur');

  // Custom image background
  await stream.updateVirtualBackgroundImage('https://example.com/bg.jpg');

  // Remove virtual background
  await stream.updateVirtualBackgroundImage(undefined);
}
```

The check matters because the skill lists Safari as not supporting virtual backgrounds.